A script that resolves spend limit increase requests for a Claude Enterprise organization needs to know whether a denial merely repeats an earlier one or contradicts an approval. The two cases get different responses. A repeat against a request already in `denied` status yields 200 and the existing resource, while an attempt against an `approved` request is rejected. This is how the Spend Limits API's deny endpoint, `POST /v1/organizations/spend_limit_increase_requests/{id}/deny`, behaves; only Claude Enterprise organizations have access to that API.